Incognito chats are temporary Claude conversations available on every plan: Free, Pro, Max, Ultra, Team and Enterprise. You open one by clicking the ghost icon in the upper right corner when starting a chat outside a project. Nothing from an incognito chat is saved to Claude's memory or to your chat history. When you want Claude to resume remembering your conversations, close the incognito chat. One caveat for Team and Enterprise accounts: incognito chats are included in standard data exports and follow the organization's data retention policies.